On Claude Enterprise, the acknowledgment that you've read the CMEK (customer-managed encryption keys) documentation comes before you supply the key ARN. You tick that checkbox together with entering a **Display name** and selecting **AWS KMS**, then click **Continue**. Next the ARN goes into **KMS key ARN**, followed by **Add**, and the addition can't be undone. The flow starts in claude.ai at **Organization settings**, on the **Data and privacy** page, with **Add key** in **Encryption keys**.